After spending time teaching a legal plugin how his company judges launch risk, an in-house product lawyer sees that a new version is out. He hesitates to update, afraid he will have to answer all the setup questions again.

He can update without repeating the work. The Product Counsel plugin (product-legal) of anthropics/claude-for-legal keeps its configuration in this file:

```
~/.claude/plugins/config/claude-for-legal/product-legal/CLAUDE.md
```

The file survives plugin updates, so setup has to be run only once. Setup is the cold-start interview, `/product-legal:cold-start-interview`, which writes this file from his answers and his past launch reviews. An update is therefore no reason to run it again. A change in the company's risk posture is, such as a new regulator, a new consent decree or a new general counsel. He can also edit the file directly or tell a skill to record a new position.